**How to ask for decisions with `AskUserQuestion` during `/claude-api latency-optimize`**

An agent running the Claude API skill's `latency-optimize` workflow, which shortens time per completed task, sometimes needs the user to decide something, such as the cost limit or which result to apply. `AskUserQuestion` is the tool for this. It presents structured questions with concrete options in place of free-text prose.

1. Write the findings first. The reply states what was examined or measured, and the tool call comes afterwards.
2. Collect the pending decisions. One call can carry several questions, so batch them instead of interrupting the user repeatedly. A first reply may hold the set of questions about the user's restrictions; later calls usually hold one question.
3. Give each question two to four concrete options.
4. Put the recommended option first and label it "(Recommended)". The restrictions questions use "(Default)" instead.
5. Leave out any "Other" choice. The tool appends a free-text option to each question automatically, so the user can already type an answer that is not listed.

A question about which result to apply might list these options:

- Apply only the changes that add no cost (Recommended)
- Apply every change that passed the eval
- Apply nothing for now

The tool may be missing in a headless run. In that case, ask one short question at a time. If the user has said not to wait for them, state the assumption being made and carry on with the work.